A brewery-management startup has its own detailed procedure for turning batch logs into quality summaries. The developer copies that procedure into every prompt, because general document creation does not capture the company's method.

Custom Agent Skills fit this case. Agent Skills extend Claude with specialized expertise, and Anthropic's pre-built set in the Claude API covers PowerPoint (`pptx`), Excel (`xlsx`), Word (`docx`) and PDF (`pdf`). Developers are not limited to those four: they can upload their own Skills through the Claude API for specialized tasks, built around their domain-specific expertise. The Agent Skills Cookbook has examples of building such Skills. In Messages API requests, Skills need the code execution tool enabled.

Skills also reach beyond the API. They can be used in Claude Code, which is relevant if the startup's engineers work there too.